**Q: I manage Claude Code for a few hundred engineers, and now and then someone says it refuses to start or seems to have the wrong policy. Which telemetry should I query?**

Query `claude_code.managed_settings_resolved` in your OpenTelemetry backend. It requires Claude Code v2.1.274 or later and is meant for three administrator tasks: spotting machines that run on a managed source you didn't expect, finding machines where the policy helper is failing, and learning why a machine refused to start.

By default the event carries the managed sources and the policy helper's state, which covers the first two. For refusals, read `error.type`, with values such as `"helper_failed"` or `"version_below_minimum"`. Refusal events aren't exported from interactive sessions in folders that haven't been trusted.